# Annotated inventory: four Enterprise Admin API keys

A Claude Enterprise parent organization holds two linked organizations, Retail and Logistics. Below are four recently created Enterprise Admin API keys, with notes on what their scopes (permissions) allow.

**Key 1, cost report.** Created in Retail with `read:analytics` and `read:spend_limits`.
*Note:* The scopes come from different APIs, the analytics APIs and the Spend Limits API, and one key may hold both. They act on Retail only, because most scopes stay within the organization where the key was created. Compliance API, group, and audit scopes are the ones that can reach further.

**Key 2, limit approvals.** Created in Logistics with `write:spend_limits` alone.
*Note:* This key can approve or deny increase requests but can't read them. Write and delete scopes leave out read endpoints, so the job also needs `read:spend_limits`.

**Key 3, network updates.** Created in Logistics with `write:ip_allowlist` alone.
*Note:* Nothing is missing. This is the single write scope that brings its own read access: it reads and replaces the IP allowlist. The IP allowlist endpoints are in beta.

**Key 4, activity export.** Created at admin.claude.com with `read:compliance_activities`.
*Note:* This key reads the Activity Feed, and it reaches both Retail and Logistics. For Compliance API scopes on a new key, admin.claude.com is the only place of creation that yields reach across all linked organizations. The scope works only while the Compliance API is on.